**Q: Can our security team screen what employees send to Claude before the model sees it?**

Yes, Inference hooks do this for Claude Enterprise organizations. You choose an AI security server, which is an HTTPS service that answers verdict requests, and you choose what gets checked. By default, that is prompts and tool calls. Each item is sent to your server and held until an allow or deny verdict comes back, and this happens before Claude processes it. File checking is also available, in beta: Inference hooks can check uploaded files along with their Microsoft Purview sensitivity labels (MIP labels).